**Go SDK, Claude message threads: what's the constructor, and how do I send a turn?**

The constructor is `NewThread` on `client.Beta.Messages`, and turns go through `Send`, which takes a context. Each call has its own params type (fields elided here):

```go
client.Beta.Messages.NewThread(anthropic.BetaMessageThreadCreateParams{...})
thread.Send(ctx, anthropic.BetaMessageThreadSendParams{...})
```

Here `thread` is the helper that `NewThread` creates. Message threads are a beta feature of the Messages API in which the server holds the conversation briefly and each later request sends only the new messages. The helper adds the `message-threads-2026-08-12` beta header, creates the thread on the first turn, and keeps the full conversation in memory. It requires `github.com/anthropics/anthropic-sdk-go/v2` v2.2.0 or later.